A multi-day planning conversation on the Claude API may become long, get summarized, and then become long all over again. Having a summary block at the start of the history doesn't prevent a further round. The application can request a new summary when length builds back up, because compaction on demand, which is in beta, supports compacting a conversation that was compacted before.